**Q: Two of our brand documents contradict each other. Does the Brand Voice plugin just stall when it hits something like that?**

No. When Tribe AI's Brand Voice plugin for Claude Cowork meets ambiguity it can't resolve, it surfaces open questions for the team to discuss. Conflicting documents are one of three cases the README names; the others are missing guidelines and divergence between the stated brand and the practiced brand. Every open question includes an agent recommendation, so the team has a proposed answer to respond to. The README describes this as turning ambiguity into a "confirm or override" interaction rather than a dead end: the team either accepts the recommendation or replaces it with its own decision.